**Q: My cost spreadsheet has prompt cache reads at 10% of the input price for every Claude model. Still correct?**

Not for all of them. The price of a prompt cache read depends on the model, so one percentage can't cover the whole sheet. As a share of the base input price:

- **2.5%:** Claude Fable 5.2 and Claude Fable 5.1
- **5%:** Claude Opus 5.6, Claude Opus 5.5, Claude Sonnet 5.6 and Claude Sonnet 5.5
- **10%:** other models

Working it through, Claude Fable 5.2 has a base input price of $8 per million tokens, so cache reads cost $0.20 per million. Claude Opus 5.6 at $4 also comes to $0.20, and Claude Sonnet 5.6 at $2 comes to $0.10. A flat 10% overstates the cost for those three.